# Welcome note to a new teammate: our three routes to Claude Fable 5.2

Hi, and welcome. Before you touch the TypeScript services, here is why the same prompt to `claude-fable-5-2` (Claude Fable 5.2) is wired three different ways.

Start with the default behavior. When the model declines a request on policy grounds, nothing else happens unless we asked for it: the request ends there. Asking means adding the server-side `fallbacks` parameter, a beta feature that makes the Claude API repeat the identical request on a second model during the same call. Our `claude-fable-5-2` code includes it by default wherever it is available.

**Route one, the interactive service on the Claude API.** It uses the beta client, one beta value and an array that names `claude-opus-4-8`:

```typescript
const response = await client.beta.messages.create({
  model: "claude-fable-5-2",
  max_tokens: 16000,
  betas: ["server-side-fallback-2026-07-01"],
  fallbacks: [{ model: "claude-opus-4-8" }],
  messages: [{ role: "user", content: "Review this deployment script." }],
});
```

**Route two, the bulk job.** Please don't copy those parameters into it unchanged. It submits work to the Batches API, and a `fallbacks` parameter is rejected there.

**Route three, the cloud deployments.** The parameter does not exist on Amazon Bedrock, Vertex AI or Microsoft Foundry. Claude Platform on AWS is a slightly different case: Anthropic's docs don't list `fallbacks` for it, so we don't send it there either. For all four, the substitute lives in our process and not on the server: we register `betaRefusalFallbackMiddleware`, the TypeScript SDK's client-side middleware, on the client.